At a brewery, the taproom tablet asks a Claude Managed Agents session to describe each beer, and staff have taped a "give it a moment" note to the screen because the panel stays blank and then fills all at once. That is the default behavior: assistant text reaches the event stream as a buffered `agent.message` event, emitted only after the model request that produced it has finished.

Live previews are the feature for showing that text while the model is still generating. The client opts in when it opens the stream, here with the Python SDK:

```python
stream = client.beta.sessions.events.stream(
    session_id=session.id,
    event_deltas=["agent.message"],
)
```

The stream then carries `event_start` and `event_delta` events ahead of the finished message. The tablet renders the fragments as they come and replaces them with the buffered `agent.message`, which remains the authoritative record.